Halfway through drafting a grant report in a Claude chat, a researcher named Ingrid realizes that the numbers she needs sit in another app. She wants to see what Claude can link to, starting from where she is. The Connectors Directory, the list of apps and services that Claude can connect to, opens from the chat itself:

1. Click the "+" button in the lower left corner of the chat, or type "/" to open the same menu.
2. Hover over "Connectors."
3. Select "Manage connectors."
4. Click the "+" button next to Connectors.

A Connectors modal opens, where Ingrid can view the available connectors by category or scroll through the complete list.